Four hops is as deep as a chain of instruction files can go in Claude Code when one file pulls in another, which pulls in another. At every link in that chain, a relative path is measured from the location of the file that holds the reference; the working directory is not the starting point. Both behaviors belong to the `@path/to/import` syntax used in CLAUDE.md files to load additional files into context.